The joint confirm doubles as protection against an unmeasured effect in an eval-driven cost-reduction search for a Claude app. The winning prompt was selected at the earlier effort point, and the direct prompt × effort interaction has not been measured. A prompt tuned under rich thinking may therefore not hold at lower effort. For that reason the last effort re-sample, Step 5, is run as a pre-registered test of model, prompt and effort together, so the reported result covers the configuration actually chosen.